Each morning a treasury analyst wants to see what every wallet holds now and what it held at the last data pull, side by side, without building the comparison by hand.

TRES Finance's Balance Trends report does this. The tres-report-advisor catalog in the TRES Finance plugin for Claude Code lists it under Balance Reports with API type `BALANCE_TRENDS` and says it compares the current snapshot to the previous data collection cycle. Its pivot tabs are the same as those of the Asset Balances report: By Asset, By Wallet, By Platform, By Position and Cost Basis. A sixth tab, raw_data, has 40 columns.

On top of everything in Asset Balances it adds four trend columns: Previous Amount (T), Previous Fiat Value ($), Amount Change (T) and Fiat Value Change ($), with T meaning token units.